Whether your admin script holds a stored key or a short-lived token, one header format authenticates it to Claude Platform's organization-management APIs. Write the word `Bearer`, then the Admin API key or the `org:admin` access token, and send that string in the `Authorization` header. If the script holds a key, it may use `x-api-key` instead.

```
# Admin API key or org:admin token
Authorization: Bearer <credential>

# Also works for an Admin API key
x-api-key: <key>
```